**Keeping finished work when Claude refuses mid-turn**

Suppose `claude-sonnet-5-5` completes several blocks of a turn and then refuses, and the developer wants a second model to take over instead of restarting. With the Claude API's Resumable Messages beta, the retry on the other model should finish its `messages` with every complete block of that turn, counting the ones in the refused response. The returned `content` gets appended to the same `assistant` message. The first thing in that response is a `fallback` block.